A product manager is handing an events table to another team and wants them to know its main fields, how it links to other tables, its pitfalls and its usual uses. The schema documentation template in the `/explore-data` skill, part of the data analyst plugin in Anthropic's knowledge-work-plugins repository, follows its header fields with four sections. Key Columns is a table with Column, Type, Description, Example Values and Notes. Relationships lists joins and parent links such as 1:many, where one row matches many rows elsewhere. Known Issues records data quality issues and gotchas for analysts, and Common Query Patterns lists typical use cases. The template's examples include:

```markdown
| Column | Type | Description | Example Values | Notes |
|---|---|---|---|---|
| user_id | STRING | Unique user identifier | "usr_abc123" | FK to users.id |

### Relationships
- Joins to `users` on `user_id`
- Parent of `event_details` (1:many on event_id)
```